To save time, an engineer on a greenhouse-monitoring product considers copying the production client ID onto his rehearsal copy of the connector. A cleaner route exists for sign-up from a connector, part of the signing in with Claude beta.

The rehearsal copy is the test server: a duplicate of the connector and its authorization server that the listing doesn't use. It gets its own OAuth app in the Claude Console:

1. Create a separate app of the same client type as the real one. His is a confidential client, so the test app is too.
2. Set it up the same way, but register the test server's redirect URI.
3. Give the test server the new app's client ID.

Publishing the test app isn't necessary.